Sam reaches his team's server through an alias in `~/.ssh/config` and types a one-time code at each login. He wants Claude to work there without setting all that up again. An SSH remote session in Claude Desktop on third-party (3P), version 1.40609.0 or later, runs the Claude Code engine on the server once an administrator allows the host in `sshHostAllowlist`.

Sam picks the host in the environment picker in Code. Claude Desktop connects through the device's OpenSSH client or its own built-in SSH client, and applies the host's entry from the device's `~/.ssh/config`. If the host asks for a password or a one-time code, the prompt appears in the app. Claude Desktop then places a remote server and the Claude Code engine under `~/.claude/remote/` in the SSH user's home directory on the host.